`team_chat:read:list_legal_hold_matter_files:admin` and `team_chat:read:legal_hold_matter_file:admin` are the two granular OAuth scopes for files in a Zoom Team Chat legal hold matter. The Zoom plugin's scopes reference, in Anthropic's knowledge-work-plugins repository, assigns the first to the endpoint "List legal hold files by given matter" and the second to "Download legal hold files for given matter". Both are read scopes with the `:admin` suffix, and the listing scope differs by its `list_` prefix and plural `files`.